**Q: Users type new product names, and my Claude Fable 5.1 agent at `low` effort either skips search or queries a reworded version. What prompt covers this?**

Put Anthropic's search nudge in the system prompt. It covers two kinds of names: those the model doesn't confidently recognize, and those from areas that shift within months, such as AI models and developer tools. It asks Claude Fable 5.1 to search before answering and to use the name exactly as the user wrote it in at least one query. Reformulated queries are still allowed alongside that one.

```text
When a query centers on a name you do not confidently recognize, or recognize from a fast-moving area like AI models and developer tools where the landscape shifts within months, the name itself is the thing to verify: search before answering, and include the name as the user wrote it in at least one query alongside any reformulations. This holds even when you have some background on it — partial background is exactly what makes an out-of-date answer sound authoritative, so familiarity is not a reason to skip the search.
```